The Claude Approvals check on a GitHub pull request can be waiting on two kinds of things. One is a problem that a commit can fix, for example open Code Review findings; the other is approvals from people. PR Steward works on the first kind and leaves the second alone. Teams should know that once PR Steward has pushed, the check can request approvals again. PR Steward, Code Review, and Claude Approvals are Claude Ship agents, and PR Steward is in public beta on Team and Enterprise plans.